**The `ultracode` setting in Claude Code**

The `ultracode` setting turns on ultracode, under which Claude orchestrates dynamic workflows for substantive tasks in Claude Code. Set it in a settings file, pass it with `--settings`, or send it in an Agent SDK control request:

```json
{
  "ultracode": true
}
```

It is a key of its own. Neither the persisted `effortLevel` setting nor the `CLAUDE_CODE_EFFORT_LEVEL` environment variable accepts `ultracode` as a value.